**Q: I want the interactive version of a connector in Claude. Where's the toggle to turn it on, and what extra access will I have to grant?**

There is no separate toggle to find. Interactive connectors are on by default once the relevant connector is enabled, with no additional setup, and they use the same permissions you granted when you connected the tool.

Getting started takes four steps:

1. Go to the Connectors Directory.
2. Find a connector marked with the "Interactive" badge.
3. Connect and authenticate with it.
4. Start a conversation and ask Claude about something that connector handles.

The interactive elements then appear automatically when they are relevant to what you asked.